How an author reaches Anthropic's March 3, 2026 tools for testing Agent Skills depends on the product in use. Someone working in Claude Code either installs a plugin or downloads from Anthropic's repo. Someone working in Claude.ai or Cowork, where Anthropic said all of the updates were available at announcement, begins with a request to Claude. In that request the user asks Claude to use the skill-creator, the tool that carries the updates.